Sync an MCP tunnel stack in Claude Enterprise five times with full Argo CD syncs, and setup runs five times. That repetition is the normal behavior of the setup component, which puts the certificates in a Secret that carries the Application's name. It stays idle during a full sync only if you supply your own server certificate or if the chart value `setup.skip` is `true`.